`claude-opus-4-6` is the model ID that selects Claude Opus 4.6. The same string applies on the Claude API, Microsoft Foundry and Claude Platform on AWS. It also applies to both offerings of Claude Models on Google Cloud, the Google managed one and the Anthropic managed one. Amazon Bedrock (bedrock-runtime) is the exception and uses its own Bedrock-style ID.